The dpa-review skill, part of the privacy-legal plugin in Anthropic's claude-for-legal GitHub repository, reviews a Data Processing Agreement (DPA) against a team's playbook. Before the term-by-term review begins, it tells Claude to answer one question: does the data flowing through this DPA include any federally regulated category? The skill's reasoning is that GDPR and state consumer-privacy law supply one floor, while federal sectoral law often supplies another that does not appear in the generic DPA playbook. An agreement that is GDPR-complete can therefore still be GLBA-blind, HIPAA-blind or COPPA-blind.